**SSH-only git server with a Claude Code self-hosted runner**

*Git host only speaks SSH. Session source URLs are HTTPS. Fix?*

Use `--git-ssh-rewrite <host>`. Before it clones, the Claude Code self-hosted runner turns a source URL like `https://<host>/...` into `git@<host>:...`, which is intended for git hosts that accept only SSH.

```bash
claude self-hosted-runner \
  --environment-secret-file /etc/claude/secret \
  --git-ssh-rewrite git.example.com \
  --git-ssh-rewrite code.example.org
```

As the example shows, you can repeat the flag to cover several hosts. It is unset by default, and it has no paired environment variable, so it must go on the command line. The runner is the process that executes Claude Code cloud sessions on your own hosts, part of self-hosted environments, which are in public beta on Team and Enterprise plans.